`chatSessionRetentionDays`, labeled "Chat retention period", is an integer key in Claude Desktop's managed configuration, available since version 1.52386.0. It deletes chats, together with their files, after the given number of days without activity, and it accepts values from 1 to 3,650. Projects and memory stay. The key applies only in third-party mode. Leaving it unset means no deletion, and a value that the app cannot read deletes nothing. Some idle sessions are kept, such as those on screen in the active window.